`match event.type` with four cases handles a Python SDK stream that uses server-side fallback, the Claude API beta (header `server-side-fallback-2026-07-01`) for retrying a refused request on another model. `message_start` records the initial model, `content_block_start` updates it on a `fallback` block, `content_block_delta` prints text from each `text_delta`, and `message_delta` reports the model and stop reason. Here `stream` comes from `client.beta.messages.create` with `stream=True`.

```python
model = None
for event in stream:
    match event.type:
        case "message_start":
            model = event.message.model
        case "content_block_start":
            block = event.content_block
            if block.type == "fallback":
                model = block.to.model
        case "content_block_delta":
            delta = event.delta
            if delta.type == "text_delta":
                print(delta.text, end="", flush=True)
        case "message_delta":
            print(f"\n{model} {event.delta.stop_reason}")
```